**Upgrading a computer use agent to Claude Sonnet 5.6 or Opus 5.6**

An agent that still sends `computer_20251124` or an older computer tool will be rejected by Claude Sonnet 5.6 and Claude Opus 5.6, and running on Amazon Bedrock gives no exemption. Those earlier versions are beta on each of the five platforms (Claude API, Claude Platform on AWS, Bedrock, Vertex AI, Microsoft Foundry), where computer use itself is generally available. The replacement is `computer_toolset_20260801`, which works without a beta header.